**Q: I learn best from working code. I'm adding login-free, service-to-service auth to our MCP setup and would love to read how it's been built already. Is there a repo for that?**

Yes, it's the `ext-auth` repository at github.com/modelcontextprotocol/ext-auth. The feature you're describing is the OAuth Client Credentials extension of the Model Context Protocol (MCP), whose identifier is `io.modelcontextprotocol/oauth-client-credentials`. With it, a client proves its identity directly to the authorization server using application-level credentials and receives an access token without user interaction. The `ext-auth` repository holds source code and reference implementations, and the extension's full technical specification is kept there as well. Before building on a particular MCP client, confirm that it supports the extension, since support varies and extensions are opt-in.